**REVIEW.md: the three review passes**

REVIEW.md is the review policy file that a tech lead writes at the repo root in Anthropic's "The AI-native SDLC playbook" (Louis Claxton, August 21, 2026), a guide to using Claude across the software development lifecycle. The sample file instructs the AI reviewer to run three passes over a pull request and to tag every finding with the pass that produced it:

```markdown
## Passes
Run three passes and tag each finding with its pass:
- Bugs: logic errors, broken edge cases, subtle regressions
- Security: injection risks, authentication gaps, PII in logs
- Compliance: the change matches spec.md, plan.md and our design principles
```